**Test connection** sends only a test prompt to your AI security server, and so do the recovery checks that run after the Inference hooks circuit breaker trips. Both are timed by **Prompt verdict timeout (ms)**, which is why Claude Enterprise organizations can change that timeout while **Check prompts and tool calls** is off. A server built only for the beta file checks must therefore return a verdict for prompts too. If it doesn't answer the recovery prompt, the breaker stays tripped until you turn **Enforce verdicts** back on.